# Exercises: scaling points in a Python desktop driver

A Python agent on `claude-opus-5-6` controls a desktop through the computer toolset, which is in beta in the Anthropic Python SDK. Its driver (the subclass of `BetaAbstractComputerToolset20260801` that operates the desktop) uses this helper:

```python
from anthropic.tools import ToolError

SCREENSHOT_SIZE = (1280, 720)
DISPLAY_SIZE = (2560, 1440)


def to_display(coordinate: list[int]) -> tuple[int, int]:
    x, y = coordinate
    width, height = SCREENSHOT_SIZE
    if not (0 <= x < width and 0 <= y < height):
        raise ToolError(f"[{x}, {y}] is outside the {width}x{height} screenshot")
    return x * DISPLAY_SIZE[0] // width, y * DISPLAY_SIZE[1] // height
```

**Problems**

1. A `left_click` arrives with `coordinate` `[640, 360]`. Which display pixel is clicked?
2. The next one carries `[1280, 100]`. What happens?
3. A `zoom` `region` has corners at (100, 50) and (500, 300). Which display area is captured?
4. Right after that zoom, a click arrives at `[300, 200]`. Which image does it refer to?
5. A scroll has no `coordinate`. What is converted?
6. The real cursor is at display pixel (1000, 600). What should `cursor_position` report?
7. Has the SDK already scaled any of these points?

**Answers**

1. `(1280, 720)`.
2. The helper raises `ToolError`, since `x` must be below 1280. Nudging the point to 1279 would click somewhere Claude did not choose.
3. The area from (200, 100) to (1000, 600). A region uses the same factor as `coordinate` and `start_coordinate`.
4. The full screenshot, so the display pixel is `(600, 400)`. A zoomed image leaves the coordinate system as it was.
5. Nothing. The scroll acts wherever the cursor is.
6. `x=500, y=300`. Reported positions go the opposite way, from display pixels to screenshot pixels.
7. No. The SDK passes them through untouched.

These answers assume every full screenshot in the session is 1280x720, a constant size with the display's aspect ratio.